# Storage Review: Archiving Events for Later Verification

A team saves Activity Feed events in a database and later checks them against the Access Transparency transparency log (beta). Their schema parses timestamps into a date type and stores empty strings as `NULL`. Both choices put verification at risk.

Verification rebuilds a leaf entry: one schema-version byte, then RFC 8785 canonical JSON of the fields that the version defines as required or optional. Those values must be the event exactly as served.

**Finding 1: timestamps are reformatted.** String values enter the leaf byte for byte, including `created_at`, `accessed_at` and `reason_code`. Storing the served strings avoids the problem. A re-derived timestamp must be RFC 3339 UTC with a `Z` suffix, and each field has its own fraction rule, shown here in Python:

```python
def created_at_fraction(micros):
    return "" if micros == 0 else f".{micros:06d}"

def accessed_at_fraction(nanos):
    if nanos == 0:
        return ""
    if nanos % 1_000_000 == 0:
        return f".{nanos // 1_000_000:03d}"
    if nanos % 1_000 == 0:
        return f".{nanos // 1_000:06d}"
    return f".{nanos:09d}"
```

`created_at` gets no digits when its microseconds are zero and exactly six otherwise. `accessed_at` gets zero, three, six or nine, whichever is shortest while preserving its nanoseconds exactly. A column that keeps only microseconds cannot reproduce the nine-digit form.

**Finding 2: empty strings collapse into `NULL`.** The leaf treats `""` and `null` as different values. A required field becomes `null` only when the feed omitted it or served `null`.

**Finding 3: the export pretty-prints JSON.** Canonical JSON needs sorted keys, no insignificant whitespace and minimal string escaping. A leaf contains no numbers, so epoch-integer timestamps are out. Optional keys join the same sort order, which puts `user_profile_id` after `type` and before `workspace_id` in a 12-key version `0x02` leaf.